**Code review: an admin cleanup script using the Anthropic Python SDK's beta organization API**

The submitted function contains four calls, and each one misuses `client.beta.organization`:

```python
def cleanup(client, org_id, api_key_id, rule_id, workspace_id):
    org = client.beta.organization
    info = org.retrieve(org_id)
    org.api_keys.delete(api_key_id)
    org.federation.rules.workspaces.remove(rule_id, workspace_id)
    org.federation.rules.delete(rule_id)
```

The first call passes an ID that `retrieve()` does not take. The method has no parameters, requests GET /v1/organizations/me, and returns a `BetaOrganization`.

The second call uses a method that is absent. The `api_keys` resource has no `delete` and no `create`. It provides `retrieve(api_key_id)`, a GET on /v1/organizations/api_keys/{api_key_id}; `update(api_key_id, **params)`, a POST to that same path; and `list(**params)`, a GET on /v1/organizations/api_keys that returns the page object `SyncPage[BetaAPIKey]`. The first two return `BetaAPIKey`.

In the third call, the arguments are reversed and both are positional. The signature is `remove(workspace_id, *, federation_rule_id)`, so the workspace leads and the rule ID is keyword-only. It issues DELETE /v1/organizations/federation_rules/{federation_rule_id}/workspaces/{workspace_id} and returns `WorkspaceRemoveResponse`.

The last call should be `archive`. Federation rules have no `delete`, and federation issuers lack it too. Archiving posts to /v1/organizations/federation_rules/{federation_rule_id}/archive for a rule and to /v1/organizations/federation_issuers/{federation_issuer_id}/archive for an issuer.

The revision drops the API key deletion:

```python
def cleanup(client, rule_id, workspace_id):
    org = client.beta.organization
    info = org.retrieve()
    org.federation.rules.workspaces.remove(workspace_id, federation_rule_id=rule_id)
    org.federation.rules.archive(rule_id)
    return info
```